**Q: How do I let Claude see why CI failed on a pull request?**

A: The Claude Code GitHub Action can read GitHub Actions workflow runs, job logs and test results on the PR where Claude is tagged, once you make two changes. First, add `actions: read` to the workflow's permissions:

```yaml
permissions:
  contents: write
  pull-requests: write
  issues: write
  actions: read
```

Second, pass the same permission to the action through its `additional_permissions` input:

```yaml
- uses: anthropics/claude-code-action@v1
  with:
    additional_permissions: |
      actions: read
```

With both in place, Claude can analyze CI failures and help debug workflow issues.